While building a language-tutoring bot, a developer tried his lesson ideas with Claude Haiku 4.5 on claude.ai. He became curious about the standing instructions the model receives there, and spent an afternoon asking it leading questions and piecing together guesses in a notes file.

That guesswork is unnecessary, since Anthropic publishes the text. The standing instructions are called a system prompt, and the one Claude Haiku 4.5 uses on claude.ai and the Claude apps appears in the system prompts release notes of the Claude Platform documentation. The Haiku 4.5 entry is at:

```
https://platform.claude.com/docs/en/release-notes/system-prompts/overview#claude-haiku-4-5
```

The published prompt is specifically the one for claude.ai and the Claude apps, which matches where he ran his trials. He can replace his notes file with the real wording and read it while drafting the instructions for his tutoring bot.